A blank `main.go` is all that exists of a newsletter generator meant to let Claude fetch the local forecast before drafting a morning email. Its author has brought in the Anthropic client, yet the helper for turning a Go function into something Claude can call doesn't resolve.

The helper lives in a second package. Go's tool runner, a beta part of the SDK that runs tools and manages the conversation with Claude, uses two imports: the client comes from `github.com/anthropics/anthropic-sdk-go/v2`, and the tool helpers from its `toolrunner` subpackage.

```go
import (
	"context"

	"github.com/anthropics/anthropic-sdk-go/v2"
	"github.com/anthropics/anthropic-sdk-go/v2/toolrunner"
)
```

Inside `main`, the program creates a client and a context:

```go
client := anthropic.NewClient()
ctx := context.Background()
```

With those in place, `toolrunner.NewBetaToolFromJSONSchema` defines the forecast tool, `client.Beta.Messages.NewToolRunner` creates the runner, and `ctx` goes to `runner.All(ctx)` when looping over messages.